**Send the `uprof_` ID once per customer, or on each call?**

*I created a user profile on Claude Platform and got an ID like `uprof_011CZkZCu8hGbp5mYRQgUmz9`. I assumed it's a one-time registration and I can forget about it afterwards.*

Keep it, because it goes on every request. Each time your platform calls Claude on behalf of that end customer, you send that customer's user profile ID with the request.

The ID is how Anthropic separates one end customer's traffic from your platform's own traffic and from the traffic of your other end customers. With that separation in place, a restriction or a ban can apply to a single user profile. Store the ID alongside your customer record so that every code path calling Claude for that customer can attach it.